**The unified HIPAA configuration and scheduled task networking**

The unified HIPAA configuration changes how network access works for Claude Code cloud scheduled tasks (formerly routines, in research preview). When an organization has it applied, the default network allowlist doesn't apply, and neither do the normal steps for adding domains to a task's cloud environment. Network access is changed through a separate procedure, titled Network access with the unified HIPAA configuration. A run that starts a new session uses the change made there.